**Evaluating a prompt and improving it with the same inputs**

A developer may want both to see how Claude handles realistic inputs and to raise the quality of its answers. One set of generated inputs supports both goals. Running Claude on them gives an evaluation, while adding them to the prompt next to ideal outputs, called golden answers, turns them into multishot examples, meaning several input/output pairs shown in the prompt. The inputs in question are the synthetic test cases that Claude creates in the Claude Cookbook's August 2024 recipe on test data for prompt templates.